**Copied a search tool string from an old tutorial**

*Beginner here. A blog post told me to use `web_search_20250305` with the Claude API and it works. Am I missing anything?*

You are on the previous version of the web search tool. It remains available, so the request is valid. What it lacks is dynamic filtering, the feature in which Claude writes and executes code to filter search results before they enter the context window, improving accuracy and token efficiency.

Filtering is supported by `web_search_20260209` and later versions, on Claude 4.6 and later models (Fable and Mythos included). To get it, change the `type`:

```json
{ "type": "web_search_20260318", "name": "web_search" }
```